Writing, structuring, debugging and stabilizing Playwright tests in TypeScript/JavaScript are the four activities addressed by one skill in the Claude marketplace's Checkly plugin. Its guidance is agent-first and centers on `playwright-cli`, which is Playwright's agent command-line interface. The skill that offers these best practices is named `playwright-best-practices-for-agents`.